A veterinary clinic chain saves Anthropic's security-related records into its data warehouse exactly as they arrive. Each analyst then reshapes them at query time, and no two queries agree on column names.

The records are Security posture activities from the Compliance API on Claude Platform. Anthropic documents how to map them to the Open Cybersecurity Schema Framework (OCSF), an open schema for security events. The conversion is work for the clinic's own pipeline, and it has a defined place there: after the activities are read and before they are stored.

The order is therefore read, map, store. The mapping step assigns each activity an OCSF class and attributes, following OCSF 1.6.0, for example copying `id` to `metadata.uid` and `type` to `metadata.event_code`. The Compliance API must be enabled before there is anything to read.